**Q: I came across something called FullEnrich in the Claude marketplace. What does it actually do?**

FullEnrich is a plugin for business-to-business (B2B) prospecting inside Claude. It covers three steps. You find B2B contacts and companies, you enrich the contacts you select, and you export the results. Enriching a contact means adding work emails and phone numbers to it. Exports come as CSV or JSON.

One detail about the phone data is worth knowing before you start. FullEnrich's Claude marketplace listing says that phone results can include personal mobile numbers associated with business professionals, so a number returned for a contact is not always an office line.